The wiki of a car-wash subscription service has a single entry titled "Replace the agents' signing key". A reviewer asks whether those steps apply both to a scheduled swap and to an exposed key.

With agent identity in self-hosted Claude Managed Agents they are two procedures. Receivers, the MCP servers or gateways that check the agents' tokens, rely on the published public keys in both.

For a planned change, publish the new key and wait until every receiver has it before any server signs with it. The old key stays published, through the `published_key_files` setting, until its tokens expire.

For a leak, act right away. Publish a key set that holds only a new key, clear the web host's cache, and restart every server with the new key. The leaked key must stay out of `published_key_files`. Receivers still accept it until they get the new set.